**Q: When a tool in Claude Code produces an enormous result that gets written to a file, is there any size limit? How would I know if something was cut off?**

There is a limit of 1 GB. Claude Code 2.1.265, released September 8, 2026, added that cap on tool results saved to disk.

You don't have to inspect the file's size to find out whether it hit the cap. The same release made the preview shown in the conversation say when a saved file was truncated. If the preview carries that notice, treat the file on disk as incomplete. The 1 GB figure applies to the result saved on disk.